Birdwatchers send a field-guide app sightings in whatever format their camera or browser produced, so the developer wrote a step that converts every picture to JPEG before Claude identifies the species. For four formats that step is unnecessary. The Claude Files API, which stores an upload and returns an ID for later requests, accepts `image/jpeg`, `image/png`, `image/gif` and `image/webp` for image analysis and visual tasks.

After the upload, the Messages API request refers to the picture with an `image` content block whose `source` has type `file`:

```json
{
  "type": "image",
  "source": {
    "type": "file",
    "file_id": "file_011CPMxVD3fHLUhvTqtsQA5w"
  }
}
```

All current Claude models support images. The app's server should hold the file IDs and never accept one from a birdwatcher's device, because any API key with access to the workspace can read any file uploaded there.